A federated gateway in Claude Tag is a service the customer runs that verifies Claude's identity token and forwards requests to internal systems. It can be added to more than one bundle, a bundle being the grouping that determines where in Slack a connection applies. Two other connection types are more restricted: an AWS role or an authorization server is connected in one bundle only.